**Q: `session.updated` came through with `metadata: {}` on Bedrock Managed Agents. Metadata wiped?**

You can't tell from the event alone. In the beta Managed Agents API on Amazon Bedrock, a `session.updated` event whose `metadata` is `{}`, or that lacks the field, covers two cases: the metadata stayed as it was, or it was cleared. To learn which, read the session itself and take the metadata from there.

When the field does contain entries, there is no ambiguity. It is then the session's full metadata as it stands after the update, so you can overwrite your local copy with it.